**Sticky routing in brief**

Sticky routing belongs to server-side fallback, the form of fallback on Claude Platform that a request sets up with the `fallbacks` field. Its job begins after a refused request has been answered by a fallback model: it keeps the turns that follow with that answering model. For example, when a `fallbacks` list sends a Claude Opus 5.6 refusal to `claude-opus-5-5` and that model replies, sticky routing holds the conversation on Claude Opus 5.5. Client-side fallback doesn't use it and relies on fallback state.